**Q: Total beginner here. If I start the Claude on Vertex AI course, what will I learn first? Does it jump straight into agents?**

No, agents come in the last topic module. Claude Academy's course "Claude with Google Cloud's Vertex AI" opens with the module "Accessing Claude with the API", which handles the basics. Its first lessons are accessing the API, Vertex AI setup and making a request. It continues with multi-turn conversations, system prompts and temperature. The last three lessons are response streaming, controlling model output and structured data. A quiz on accessing Claude with the API closes the module before the course moves to prompt evaluation.